A computer science student, Kofi, built a small service that remembers every Zoom notification it has handled so that repeats are ignored. His mentor asks what stops that list from growing for as long as the service runs.

The retry-deduplication example for webhooks in the Zoom plugin (anthropics/knowledge-work-plugins) answers with a timer. It keeps the ID of each processed event in a Set named `processedEvents` and removes each ID after 2 hours:

```javascript
// Clean up old entries after 2 hours
setTimeout(() => processedEvents.delete(eventId), 2 * 60 * 60 * 1000);
```

The expression `2 * 60 * 60 * 1000` is 2 hours in milliseconds, and `eventId` is the unique ID built for that event. By the example's account, Zoom retries a failed webhook after waits of 5, 20 and 60 minutes, 85 minutes in total, so the ID outlasts all three retries.